**`body` in a peer origin (TypeScript Agent SDK)**

`body` is an optional string in a `peer` origin, which the TypeScript Agent SDK attaches to messages from another Claude Code agent. It contains the text between the `<cross-session-message>` or `<agent-message>` tags in the message text, `message.content`. The field requires Claude Code v2.1.205 or later and can be absent. It isn't necessarily everything Claude can read, because the message text can also include notes added by Claude Code or the desktop app.

```typescript
{ kind: "peer"; from: string; body?: string } // excerpt of SDKMessageOrigin
```